**In my Python desktop driver for Claude, should `close()` shut my display first or call the parent first? A skeleton would help.**

Call `super().close()` first, so no call is still using the desktop when it closes. This beta computer toolset skeleton uses `display` for your own desktop wrapper. Each method takes `context` and an `input` typed from `anthropic.types.beta`.

```python
from anthropic.tools.computer import (
    BetaAbstractComputerToolset20260801,
    BetaComputerCursorPositionResult,
    BetaScreenshotResult,
    BetaToolsetCallContext,
)
from anthropic.types.beta import (
    BetaComputerCursorPositionInput,
    BetaComputerKeyInput,
    BetaComputerScreenshotInput,
    BetaComputerTypeInput,
)


class MyDesktop(BetaAbstractComputerToolset20260801):
    def __init__(self, display, **options):
        super().__init__(**options)
        self.display = display

    def screenshot(
        self, context: BetaToolsetCallContext, input: BetaComputerScreenshotInput
    ) -> BetaScreenshotResult:
        data = self.display.png_base64()
        return BetaScreenshotResult(data=data, media_type="image/png")

    def cursor_position(
        self, context: BetaToolsetCallContext, input: BetaComputerCursorPositionInput
    ) -> BetaComputerCursorPositionResult:
        x, y = self.display.cursor()
        return BetaComputerCursorPositionResult(x=x, y=y)

    def type(
        self, context: BetaToolsetCallContext, input: BetaComputerTypeInput
    ) -> None:
        self.display.type(input.text)

    def key(self, context: BetaToolsetCallContext, input: BetaComputerKeyInput) -> None:
        self.display.press(input.text, input.repeat or 1)

    def close(self) -> None:
        super().close()
        self.display.close()
```

`screenshot` returns a base64 PNG, and `key` falls back to one press when `repeat` is unset. Since the class implements `type` and `key`, construct it with a `confirm` callable or turn those tools off with `configs`.